A developer is planning an afternoon for an AI-guided self-assessment and wants two answers first: how much time to block, and what she will have in hand when it ends, since the official record is still a spreadsheet.

Jamf's self-evaluation skill, a guided conversation that its engineering team built in Claude Cowork, gives a reference point. Nick Benyo, a software engineer at Jamf, told Anthropic that a typical session runs 60 to 90 minutes, with a visible checklist tracking progress along the way. At the end the skill produces two outputs. The first is a file that the engineer can review and paste back into the original performance review spreadsheet. The second is a summary report containing a level assessment and a development plan.